A strength coach reviewing automatically graded meal plans from a Claude prompt has firm views on what a usable plan contains. A plan without calories or portion sizes is worthless to her athletes, and she wants the grading to look for those items.

In Claude Academy's "Claude with Amazon Bedrock" course, the `run_evaluation` method of the Python `PromptEvaluator` class accepts an `extra_criteria` argument, text that adds criteria to guide the grading. The course's meal plan example lists three requirements:

```python
results = evaluator.run_evaluation(
    run_prompt_function=run_prompt,
    dataset_file="dataset.json",
    extra_criteria="""
    The output should include:
    - Daily caloric total
    - Macronutrient breakdown
    - Meals with exact foods, portions, and timing
    """
)
```

Here `evaluator` is a `PromptEvaluator` instance, and `run_prompt` is the function that takes a test case's inputs and returns the model's response. Her must-haves go into that string as plain lines.